**The server API key in a worker's environment**

The server API key of self-hosted Claude Managed Agents is readable by agents when a worker of your own holds it in an environment variable. Fix this in order. Take the key out of the worker, then replace it with the same procedure used for the sample server API key, and replace your environment keys as well. You can do this before upgrading, and the exposed key stays valid until it is replaced.